**Questions and answers about setup and audiences in Eulerian Marketing Platform**

*What is Eulerian Marketing Platform on the Claude marketplace?*
It is an MCP integration that gives Claude a direct connection to a user's Eulerian Technologies account. The listing, at claude.com/marketplace/plugins/eulerian-marketing-platform, summarizes it this way: "Ask Claude about your Eulerian data — analytics, multi-touch attribution, audience segments, and campaign activation — in plain English."

*Can Claude change the tracking setup, or only read reports?*
The listing says that Claude can manage the full tracking setup, under the heading of collect and tracking configuration. That setup includes websites and tracking hostnames, campaigns and publishers, products, goals and funnels, and profiles, sections, labels and custom parameters. SEM accounts, SEM campaigns and SEM creatives are covered as well.

*Does the integration handle cookie consent settings?*
Yes, in the area that the listing calls Consent & Cookie Management (CMP). Claude can configure three things there: cookie consent rules, TCF v2 vendors and consent categories.

*What is Cookiepedia used for?*
Cookiepedia is a database that Claude can query through the CMP area of the integration. It is the place to look for vendor and tool information.

*What can Claude do with segments?*
It can build, search and manage audience segments, and it can do the same for external segments. Partner segments can be synced.

*Which other audience functions are available?*
According to the listing, Claude can configure Eulerian's audience engine, run saved queries and manage server-side user data workflows.